**Fixing a draft: small edits or missing context**

Two drafts come back to Rosa, who handles communications for a city library. The newsletter is good apart from a long introduction. The branch hours flyer is wrong throughout, because it uses a schedule that was replaced last month.

Claude Cowork handles these cases differently. When a draft is mostly right, tell Claude what to change and don't start over, because Claude remembers the conversation and edits faster than it regenerates. For the newsletter, Rosa writes, "Cut the introduction to two sentences."

When a draft is fundamentally wrong, the prompt was missing an essential piece of context. The fix is to point Claude to that context and ask it to make adjustments. For the flyer, Rosa writes, "The current schedule is in the Summer Hours folder. Update the flyer to match it."